`--no-browser` stops `ant beta:sessions connect --web` (`ant` CLI 1.32.0 or later) from launching a browser. The URL of the Claude Managed Agents session viewer is printed either way. That URL can be opened one time, within 2 minutes of being printed. The tab in which it was opened can be reloaded, but showing the viewer anywhere else requires running the command again.

```bash
ant beta:sessions connect sesn_011CZkZAtmR3yMPDzynEDxu7 --web --no-browser
```